# Letter to a new teammate: why we store the whole conversation

Welcome aboard. You asked why our transcription service saves every message even though it uses message threads on the Claude Messages API. The reason is async tools, whose calls can deliver a late result, meaning a result sent in a later message than the call's first one.

A thread begins with a create request, and everything after that is a continue request. Any continue request that carries a late result can come back as a 404 with the code `thread_not_found`, even seconds after the thread last worked. Some threads take no late results at all, and that error is the only way to find out. We recover by building a new create request from our stored copy, with the result included. This works because a create request accepts whatever results a request without `thread` accepts. Don't treat it as permanent, since the replacement thread can expire and some threads repeat the error for each later result.

The stored copy serves a second purpose. Continue requests can't send `tools`, so the wait tool has to be declared at creation. If someone forgets, the repair is again a replay in a new create request. That changes `tools`, and on some models `thinking` blocks have to be left out of the replay.

Two kinds of conversation skip `thread` entirely. Threads are short-lived, so our jobs whose late results would mostly arrive after expiry go without one. The same holds when a call is still running at a `compaction` block. A late result on a thread that starts at such a block is expected to get the 404 as well.